**Q: How should my Python code cope if Claude's response has no call to my extraction tool in it?**

Follow the pattern in the April 2024 Claude Cookbook recipe on JSON extraction with tool use. Set the result variable to `None` before scanning `response.content`, overwrite it only when a matching `tool_use` block appears, and check it afterward:

```python
json_summary = None
for content in response.content:
    if content.type == "tool_use" and content.name == "print_summary":
        json_summary = content.input
        break

if json_summary:
    print("JSON Summary:")
    print(json.dumps(json_summary, indent=2))
else:
    print("No JSON summary found in the response.")
```

With no match, the variable stays `None` and the fallback message prints. The recipe's entity example does the same with `json_entities` and the message "No entities found in the response."